A founder who wants their first agent version to perform write-actions is not refused: the actions can be gated with `always_ask` or run as paper or sandbox variants, although starting with drafts is what gets recommended. A UI built on top of the agent is likewise acceptable. Sub-second latency and live phone calls belong to a different category, the hard limits. This separation of limits from defaults is a design decision of launch-your-agent, Anthropic's Claude Code skill for building on Claude Managed Agents.